Per-message effort is delivered as a `system` message, just like a mid-conversation change, so every backup model you name must support `system` messages. Claude Sonnet 5 fails that test, while Claude Opus 4.8 disregards the per-message effort without an error. Async tools and forced tool use impose the same all-models condition on a named list, and default routing passes over models that lack async tools. These compatibility checks govern the `fallbacks` field in the Claude API's server-side fallback beta.